**Q: Am I right that a job title alone won't set off the exempt misclassification flag in the termination-review skill of Anthropic's employment-legal plugin?**

You're right. The flag fires only when all three conditions hold:

1. The employee works in a state with a high exempt salary threshold: CA, NY, WA, CO or AK, or another state listed as high-threshold under Known classification risk areas in the `## Wage & hour` section of the plugin's CLAUDE.md configuration.
2. The employee is classified exempt, meaning salaried with no overtime.
3. The title contains "supervisor," "lead," "coordinator," "analyst," "administrator" or "specialist." The match is case-insensitive, and it extends to any equivalent-scope title that the practice profile flags as risky.